**`user.*` and `org.*` event types in the Claude for Government Compliance API**

`user.*` and `org.*` are two categories of audit event emitted by the Claude for Government Compliance API. The user category includes `user.created`, `user.signed_in`, `user.role_changed`, `user.seat_tier_changed`, `user.deactivated`, and `user.reactivated`. The organization category includes `org.created`, `org.renamed`, and `org.deactivated`. These lists are examples of what is emitted today, and more types may be added, so collectors should forward types they do not recognize.